`delivery` is the attribution for a message that a remote session received outside its own turns, in Anthropic's Compliance API remote session messages. It is a PollEvent, SessionNotice, QueuedNotification or Unknown object, and null on other entries, with exceptions when content could not be read. Clients should key on it rather than on the message's first text line, since the server recorded every value and took none from the text. An entry with several events has one text block per event, and `delivery` describes the first that names a sender. Types may be added; treat an unrecognized `type` as `unknown`.